The engineering lead of a freight-quoting service is drawing up next year's roadmap. His quoting pipeline runs on Claude Fable 5, and he needs to know how long he can leave it alone before a switch might be forced on him.

Two lifecycle facts on Claude Platform answer this. First, the status of Claude Fable 5 (`claude-fable-5`) is Active (legacy): it is still available, though it is no longer the current Fable model. Second, its retirement will come no sooner than June 9, 2027, one year after its release on June 9, 2026. That date is the earliest possible retirement and is not a scheduled shutdown day. He can plan on Claude Fable 5 remaining available until at least June 9, 2027, and schedule a move to Claude Fable 5.2, the current Fable model, ahead of that date.